**Is there a cap on how many organization webhook endpoints we can register?**

The cap is 32 per organization. In the organization webhooks beta on the Claude API, a request that would take you above 32 organization webhook endpoints is rejected with a `400`.

To see what you already have, list your endpoints. This Python SDK example uses an Admin API key from `ANTHROPIC_API_KEY`:

```python
client = anthropic.Anthropic()

endpoints = client.beta.organization.webhooks.list()

for endpoint in endpoints:
    print(f"{endpoint.id}: {endpoint.url} ({endpoint.state})")
```

Remove one you no longer need with `DELETE /v1/organizations/webhooks/{webhook_endpoint_id}`. One endpoint can also receive several event types, since its `enabled_events` field is a list.